Managing which workspaces are attached to a federation rule in the Claude API comes down to adding one, listing them, or removing one. Those three jobs map to three beta organization endpoints named Add Federation Rule Workspace, List Federation Rule Workspaces, and Remove Federation Rule Workspace. An Admin API key cannot call any of them; an OAuth access token with the `org:admin` scope is required.